Three domains must be reachable in every deployment of the Claude for M365 Office add-in: `pivot.claude.ai`, `appsforoffice.microsoft.com`, and `ajax.aspnetcdn.com`. When `claude.ai/api/` and `login.microsoftonline.com` join them, the result is the always-required set for third-party platform (3P) deployments, which sign in through Microsoft Entra ID. When `claude.ai`, `hcaptcha.com`, `*.hcaptcha.com`, `assets-proxy.anthropic.com`, and `api.anthropic.com` join them instead, the result is the always-required set for Anthropic API (1P) deployments, which sign in with Claude accounts.